Back from a week of leave, account executive Rafael has sixty accounts and one free morning. He types, "what should I work on today". That phrase is one of the triggers of the watchlist skill in the partner-built Common Room plugin (anthropics/knowledge-work-plugins), which monitors a seller's accounts and champions for what changed. The skill gathers changes such as web visits, new people engaging, hiring, news and job moves, and then tells Claude to lead the report with the three to five changes most worth acting on. Four things set the ranking: recency, signal strength, fit and deal stage. The top items go into a table headed "Act on these", each with a reason it matters and a next step. Smaller changes get one line per account under "Also changed", which Rafael can read after the short list.